**Do strict tools accept a richer schema than JSON outputs do?**

*My schema got rejected for JSON outputs. Could I move it into a tool with `strict: true` and get around the restriction?*

That won't help. Claude structured outputs constrain a response to a JSON Schema in two ways: JSON outputs, where the reply follows your schema, and strict tool use, where you set `strict: true` on a tool so its input follows the schema. Both support standard JSON Schema with some limitations, they share those limitations, and they run through the same grammar pipeline. An unsupported feature such as `oneOf` therefore fails in either place. Also check which model you call, because some rules and limits differ on Claude 5.5 and earlier models.